**Worked Example: A Contract Summarizer With Little Room Left**

A team wants to hill-climb a Claude-powered summarizer with `/claude-api hillclimb`, which means repeated rounds of changing the app and re-running a fixed eval. All figures here are illustrative, on a 0 to 100 scale.

The run's manifest shows an aggregate of 99. Nobody expected that, and a number too good to be true is handled as a measurement bug until a manual cross-check clears it. The cross-check is already a scheduled step. An engineer recomputes the score from the per-instance values in `results.jsonl` and gets 94. The manifest field had summed values that should have been averaged, the kind of mixup that passes for a breakthrough. The reported baseline is 94.

Three numbers then go in front of the team lead:

| Quantity | Value |
|---|---|
| Noise floor of the eval on the target metric | 7 points |
| Headroom (ceiling 100 minus baseline 94) | 6 points |
| Smallest improvement the team would act on | 3 points |

A noise floor bigger than either of the other two numbers blocks the climb, and this one is bigger than both. A perfect summarizer would gain 6 points, which is still inside the noise. No edit could register as a real in-scope win.

The engineer says so immediately, before any round is spent, and offers three remedies:

- Run more reps of each case.
- Add more cases to the eval.
- Switch to a finer-grained metric.

The lead chooses more cases, and the comparison is repeated on the new baseline before round 1.